Cortellis Regulatory Intelligence, the Insira connector that links Claude to Insira's global regulatory content, shows a single entry under Tools on its Claude marketplace page. That tool is named `Cortellis_Regulatory_Intelligence_Agent`, written with underscores between the four words. No other tool appears in the listing on claude.com.